Captions for a stock-photo library are paired with images by position: first answer to first photo, second to second. After a bulk Claude run, a lighthouse is described as a bowl of noodles.

Position can't be trusted, because the Message Batches API (asynchronous processing of many Messages requests) does not guarantee the order of results. The link between a request and its result is `custom_id`, an identifier that the developer sets. It must be unique for each request in the batch, and a meaningful value makes matching easy. In Python:

```python
from anthropic.types.message_create_params import MessageCreateParamsNonStreaming
from anthropic.types.messages.batch_create_params import Request

request = Request(
    custom_id="photo-48213",
    params=MessageCreateParamsNonStreaming(
        model="claude-opus-5-6",
        max_tokens=1024,
        messages=[
            {"role": "user", "content": "Write a caption from these tags: lighthouse, dusk, waves."}
        ],
    ),
)
```

With the photo's own number inside `custom_id`, the developer looks up each image by that value, whatever order the captions arrive in.